**The 29-day window for collecting batch output**

An app has 29 days to collect the output of a group of requests that it submitted to the Claude API together. The clock starts at creation of the batch, so the processing time, which can run up to 24 hours, falls inside the window. Fetching should be scheduled within that period. This 29-day figure is the availability period for Message Batch results.